Two engineers transferred to a sister organization last month, and a third was deactivated. Now the operations lead who tracks per-person Claude usage sees blank names in his report, because his script matches rows by email address.

In the Claude for Government Analytics API (beta), a request with `group_by[]=actor` describes each member in `group.actor`. Its `deleted` field becomes `true` once a member is deactivated or moved to another organization. After a move, `name` and `email_address` are `null`, while `user_id` stays.

So `user_id` is the value to match on. He changes the script to key rows by `user_id` and reads `deleted` to mark former members. If he wants their usage left out entirely, `exclude_deleted_users=true` does that. It requires `group_by[]=actor`, and the totals drop.